# Case study: counting sessions in Claude for Government

Lee opens the **Sessions** tab in the Claude for Government web portal and finds five rows. Each row is one active sign-in, showing the kind of application, how the session was established, and its start time.

- Three rows are browser sessions established by **single sign-on**, meaning that Lee authenticated through the agency's identity provider. One is labeled **this session** because Lee is using it now.
- Two rows are application sessions, from Claude Desktop on two computers, established by **device pairing**: each sign-in was approved in a browser, linking the application to Lee's account.
- No row shows **email link**, a one-time link sent to the inbox. Lee is neither a Primary Owner nor a tenant administrator, and only those roles can sign in that way.

**What does a fourth browser sign-in do?** Browser sessions are limited to three in total, so Claude for Government ends Lee's browser session that expires soonest. The Claude Desktop sessions stay, since the session ended is of the same kind as the new sign-in.

**What about a third Claude Desktop sign-in?** It fits, because each Claude application allows up to six active sessions. A seventh in Claude Desktop would end the Claude Desktop session closest to expiry.

**How long can the Claude Desktop sessions last?** The idle timeout, or a maximum session length set by the agency or organization, may end them first. Otherwise Claude Desktop prompts Lee to sign in again once 30 days have passed since the last sign-in to it on that particular computer.